Pro-tier rate limits cover just two plans in this product line: Annual Prepay Monthly Usage and the deprecated Pay As You Go. Any plan other than those two is held to the Business+ tier instead. The rate-limits reference of the Zoom plugin, in Anthropic's knowledge-work-plugins repository, gives this mapping of plans to Zoom API limits for Zoom Video SDK accounts.